An open-source maintainer publishes a command-line tool that sends a spreadsheet of prompts to Claude in one bulk submission and collects the answers later. His README has a small table describing the endpoint that the tool calls, and the row labeled "HIPAA" is still blank.

The tool wraps the Message Batches API, which processes many Messages requests asynchronously through `/v1/messages/batches`. For that endpoint, the correct entry is "Not eligible": batch processing is not eligible for HIPAA coverage. The neighboring row for zero data retention gets the same value, with the detail that retention lasts 29 days and asynchronous storage is required.

```markdown
| Endpoint             | Zero data retention | HIPAA        |
| -------------------- | ------------------- | ------------ |
| /v1/messages/batches | Not eligible        | Not eligible |
```

Eligibility is separate from availability, since batch processing itself works on every Claude model.